**Q: One Skill per request, right? My job needs a spreadsheet and a slide deck.**

That limit doesn't exist. Claude Skills, the packages of instructions, code and resources that give Claude specialized capabilities, are composable: multiple Skills can work together in a single request to handle a complex workflow. For your job, list both the `xlsx` and `pptx` Skills. In the Python SDK, using the beta API as of October 2025:

```python
response = client.beta.messages.create(
    model="claude-sonnet-4-6",
    max_tokens=4096,
    container={
        "skills": [
            {"type": "anthropic", "skill_id": "xlsx", "version": "latest"},
            {"type": "anthropic", "skill_id": "pptx", "version": "latest"},
        ]
    },
    tools=[{"type": "code_execution_20250825", "name": "code_execution"}],
    messages=[{"role": "user", "content": "Create a sales spreadsheet and a summary deck."}],
    betas=["code-execution-2025-08-25", "files-api-2025-04-14", "skills-2025-10-02"],
)
```

Keep the code execution tool in the request, since Skills require it.